Version 2.1.333 is the earliest Claude Code release that Anthropic's Nov 30, 2026 changelog names for local code reviews guided by REVIEW.md, the root file on a repository's default branch where a team writes its review instructions. On the plan side, any plan that includes Claude Code qualifies. With 2.1.333 or a later version in place, the user begins the review by running this command in Claude Code:

```
/code-review
```